A retired engineer who works on geometry as a hobby types in a new question from the same folder he used last month, and the run halts after one sentence instead of starting.

The `/math-proof:siege` skill of the math-proof plugin for Claude Code keeps its files in a run directory, `./math-proof-run` by default, and treats an existing `state.md` there as a resume. It stops instead of resuming in two cases. One is his: the directory holds a run on a different problem. The other is that the problem matches but `state.md` records "phase: finished"; then it says where `proof.md` is, and `result-so-far.md` if that exists. In both cases it tells the user that `DIR=<another directory>` selects a fresh run. He puts the setting before the problem:

```
/math-proof:siege DIR=./second-run problem.md
```